**Troubleshooting tools, plugins and restarts after Claude Desktop v18.19841.1**

These entries cover third-party (3P) deployments of Claude Desktop and the changes released on 2026-12-01.

**Symptom: web fetch is off.**
The release added `replacesBuiltinTools` to `managedMcpServers` entries, which let web fetch get every page through an organization's own MCP tool. Web fetch turns off when more than one server has it. Keep it on one server only.

**Symptom: a connector call is refused.**
The app began to refuse any call to a tool that the connector's server did not list when it last connected. Compare the tools after the reconnect. Renamed tools call for a new session. Fewer tools call for quitting and reopening Claude, once the server or gateway lists them all again.

**Symptom: a plugin from a git marketplace is missing.**
For git entries in `allowedPluginMarketplaces`, the app began to copy the files behind symbolic links, and the update fetched those marketplaces again, even at a pinned commit. A plugin was left out when its folder or manifest was a submodule or a link that the app could not copy. Put real files in those places, then update the pin.

**Symptom: Claude Code restarted mid-conversation, or a task's background work ended.**
Look for a recent change to Desktop's configuration, Claude Code's managed settings or `managed-mcp.json`. After such a change, the next message in an open chat, task or local Code session usually restarted Claude Code and continued. A plugin change had the same effect, though for Code only on macOS. A task's background work could end at that point.